**Leftover processes after a Claude Desktop SSH session on Windows**

Ending a Claude Desktop SSH session doesn't guarantee that a Windows remote machine is clear of processes from it. Look over the machine afterward for two kinds of leftovers. Programs launched by Claude Code during the session may still be active. Desktop's own helper program, installed with Claude Code by default, won't shut itself down either; it lives in `~/.claude/remote/`.